A product manager named Idris is drafting a settings page for an agent used by a restaurant group. One row controls the rule under which each memory tool is permitted to run, and he needs to know how many choices that row should offer.

For a memory tool in Claude Managed Agents on Amazon Bedrock, the field is `permission_policy`, the permission policy for tool execution. Its value is one of three policy types: `BetaManagedAgentsAlwaysAllowPolicy`, `BetaManagedAgentsAlwaysAskPolicy` or `BetaManagedAgentsAutoPolicy`.

The field appears in two objects. In `BetaManagedAgentsMemoryToolConfig`, the configuration with every default filled in, it holds one of the three. In `BetaManagedAgentsMemoryToolConfigParams`, the per-tool override, it is optional and may also be null, and a policy set there overrides the `default_config` setting. Idris gives the row three policy choices.